**Why a known `btgt_` identifier can come back as 404**

A Bundle Target identifier can yield HTTP 404 from the Claude API after that Bundle Target has been detached. The same status appears when the path pairs one Bundle's `bundle_id` with a `target_id` that is another Bundle's Bundle Target. A Bundle Target is one Bundle attached to one Slack channel or workspace. Both outcomes are the behavior of the beta Claude Tag endpoint Get Bundle Target.